Nadia runs a front-end team and dislikes one export style in the team's modules. She told Claude Code to stop using it but never said what she preferred, and she realizes that the instruction leaves the choice of alternative to Claude.

The fix is a change of wording in CLAUDE.md, the guidance file Claude loads at launch. A rule that forbids something should also say what to do instead. Otherwise the door stays open.

- **Leaves it open:** "Don't use default exports."
- **Closes it:** "Use named exports, not default exports."

The first version raises the question of what comes next and does not answer it. The second names the replacement, so nothing remains to misinterpret. Nadia goes through her CLAUDE.md, finds each line that only bans a behavior, and adds the behavior she wants in its place.